**Briefing: strings and fields that changed in Claude Code 2.1.332**

Teams that match on names or text from Claude Code, Anthropic's agentic coding tool, have four changes to check in version 2.1.332.

**Service name in telemetry.** Claude Code reports telemetry through OpenTelemetry, where `service.name` labels the program that sent the data. Sessions in the desktop app's Code tab now default to `claude-code-desktop`. A filter keyed on `claude-code` needs updating. The alternative is to set `OTEL_SERVICE_NAME` so that the old name stays:

```bash
export OTEL_SERVICE_NAME=claude-code
```

**Contents of `tool_input`.** For text sent through SendUserMessage or Cowork's message tool, the OpenTelemetry `tool_input` field now shows only the length of that text. The exception is when response logging is on:

```bash
export OTEL_LOG_ASSISTANT_RESPONSES=1
```

**Token prefix on the self-hosted runner.** The prefix of `CLAUDE_CODE_OAUTH_TOKEN` can now end in `oat02-` as well as `oat01-`. The changelog tells operators to update proxy rules and log scrubbers that match `oat01-`, and to mask the whole value.

**Wording for scheduled work.** The `/schedule` command, permission prompts and the cloud offer shown by `/loop` now say "cloud scheduled task" where they said "routine" or "cloud schedule". The `/routines` command still works, so the old command name needs no replacement, although internal guides that quote the old wording will no longer match the screen.